**I run gels and cell cultures all day and have barely touched a chatbot. I assume Claude Academy's science course is meant for the bioinformatics crowd?**

That assumption is mistaken. AI Fluency for Scientists (beta) on Claude Academy is written for working scientists across the life sciences, and it names bench, computational and clinical researchers alike. No prior AI experience is needed, so someone coming straight from wet-lab work is squarely in the intended audience. The lessons are short, between 2 and 7 minutes each, which makes them easy to fit between experiments. Most of them are hands-on exercises that you carry out in Claude rather than material you only read.